Turning a filename into a full path takes Claude two kinds of tool calls in the Claude Academy video conversion example for the Model Context Protocol (MCP). After the user requests a conversion, Claude first has to learn which directories are open to it, and it gets that answer from `list_roots`. It then reads those directories to locate the video, using `read_dir`. Once the file turns up, the conversion tool receives its complete path. The accessible directories that drive this sequence are called roots.